A teammate who only needs to read a shared Claude project's knowledge and instructions and chat inside it, with no ability to make changes, should be given "Can view." A teammate who will change the instructions or knowledge, update member settings, contribute actively, or add project tags (Enterprise plans) needs "Can edit." One of these levels is selected for each member when a classic project is shared on a Team or Enterprise plan.